Priya's team starts Claude Code through a launcher script that another group owns, and she can't change its command line. She still wants two in-house plugins to load. A plugin is a directory of skills, agents, hooks, and MCP servers that Claude Code loads as one unit.

The usual route is the `--plugin-dir` flag, which loads a plugin for one session without installing it. When that flag can't be added, Claude Code reads the `CLAUDE_CODE_PLUGIN_DIRS` environment variable instead. Priya lists the absolute paths of both plugins in it.

Three conditions apply. The variable needs Claude Code v2.1.280 or later. Project settings and local settings can't set it, so putting it in her repository's settings won't work. Managed settings can also turn off both `CLAUDE_CODE_PLUGIN_DIRS` and `--plugin-dir`, which is worth checking if nothing loads.